**Pre-launch checklist item: "limits".** *I've written down 300 creates and 1,200 reads per minute for Claude Managed Agents. Our projected peak is far below both. Can I tick the box?*

Not yet, because the list is incomplete. Those two numbers are the endpoint limits for Claude Managed Agents (beta): 300 requests per minute on create endpoints such as agents, sessions and environments, and 1,200 requests per minute on read endpoints such as retrieve, list and stream, each counted per organization. Two more constraints exist at the organization level, and both apply to Managed Agents usage: your spend limits and the rate limits of your usage tier. Having room under the endpoint figures tells you nothing about those. Add a line for each and compare them with your projected peak.